**Q: Couldn't the structure predictors have seen these PD-L1 complexes in training? That would inflate Binder Gauntlet's back-test.**

That concern is valid, and the back-tests page lists it as a caveat. Every known binder in the Binder Gauntlet PD-L1 back-test has a public co-crystal structure with PD-L1. Structure predictors are trained on that public database, so some complexes may be partly recalled. Recall did not rescue atezolizumab, durvalumab or KN035, which the screen of ESMFold2 fast, ESMFold2 full and Protenix still scored like non-binders. It may, however, flatter the binders that were found, such as avelumab's variable region or the de novo binder DBL2_02.